On the first morning of a pilot, a grants officer opens the new Claude pane in Excel, signs in, and is told that Claude for Microsoft 365 is not turned on for her organization. Her Microsoft 365 administrator rechecks the deployment and finds nothing wrong.

That message points to a setting in Claude for Government. Claude for Microsoft 365, the Office add-in that is in early access there, is controlled by the **Claude for Microsoft 365** switch under Product availability. The switch is off by default, and while it is off, users who sign in from the add-in see exactly this notice.

The agency's Claude for Government administrators handle the switch. They can turn it on for everyone or for one group, which suits a pilot team. It should be confirmed before the add-in's manifest, the XML file that installs it, is deployed.